Before a sprint, the two engineers behind a ferry-booking assistant want to know which part of their `anthropic` Python SDK upgrade from 0.x to 1.x needs real thought and which part is routine editing. Their oldest module still sends Claude a single prompt string and gets a continuation back.

That module is the part to budget time for. It uses Text Completions, the older interface called with `client.completions.create()` and served at the `/v1/complete` endpoint. Version 1.x removes that method. Each call has to be rewritten for the Messages API as `client.messages.create()`, which takes a `messages` list of `user` and `assistant` entries and returns its text in content blocks.

Porting Text Completions to Messages is the one non-mechanical change in the 0.x to 1.x upgrade: the prompt string has to be split into roles, the parameters adjusted, and the response read differently.